**Preserved thinking and API-written summaries**

Preserved thinking, on Claude models such as `claude-opus-5-6` and `claude-sonnet-5-5`, means that earlier thinking blocks sent back to the model are verified against the conversation that produced them. That verification is called the prefix check. Compaction (beta, header `compact-2026-09-04`) swaps part of the conversation for a summary, which changes what the thinking came after. The prefix check tolerates this one substitution when the Claude API itself wrote the summary. As a result, thinking in kept turns, the turns that follow the compaction block, can remain valid, provided the other conditions for kept thinking also hold.